**Q: How do I make Claude reject prompts when our hook server times out?**

Under "Failure handling" in the inference hooks settings, set "Mode" to "Block the request." Owners and Primary Owners of the Claude Enterprise organization are the ones who manage inference hooks.

That mode applies to more than timeouts. It blocks the request whenever the server your organization hosts to allow or deny prompts doesn't answer in time, can't be reached, or returns an error. If you leave the setting alone, the default applies, and requests in any of those three cases go ahead without being checked against your policy.